# Code review: a TypeScript Claude Agent SDK step in a CI pipeline

**Submitted change.** A developer adds an agent step to the team's CI/CD pipeline using the Claude Agent SDK for TypeScript:

```typescript
import { query } from "@anthropic-ai/claude-agent-sdk";

const summary = query({
  prompt: "Summarize the failing tests",
  options: {
    systemPrompt: "You are a helpful coding assistant"
  }
});
```

**Reviewer comment.** This call never sets `settingSources`, the option that controls which on-disk settings the agent reads. Without it, `query()` follows the Claude Code CLI and loads user, project, and local filesystem settings. Whatever local customizations exist where the job runs would therefore reach the agent. CI/CD pipelines are one of the places where keeping those customizations out matters most, together with deployed applications, test environments, and multi-tenant systems.

**Requested change.** Pass an empty list to isolate the agent from filesystem settings:

```typescript
import { query } from "@anthropic-ai/claude-agent-sdk";

const summary = query({
  prompt: "Summarize the failing tests",
  options: {
    systemPrompt: "You are a helpful coding assistant",
    settingSources: []
  }
});
```

**Author reply.** Does the empty list mean that the agent reads nothing from its surroundings?

**Reviewer answer.** No. Some inputs fall outside the control of `settingSources`, and the SDK reads them even when the value is `[]`. The empty list covers filesystem settings and is not a guarantee about every input. If this step is ever ported to the Python SDK, the equivalent is `setting_sources=[]`, and it isolates only on versions later than 0.1.59, since Python SDK 0.1.59 and earlier handled an empty list as if the option were absent.